The Claude tab in Claude Desktop 20.24353.0 or later can trigger a request for Claude Code's server-managed settings. On 3P (third-party inference) with the Claude API as provider, meaning `inferenceProvider` is `anthropic`, starting a task or chat in that tab can make the app ask Anthropic for those settings, as Code sessions also do. The permission rules and hooks that the settings contain don't apply to tasks and chats.